The job of `ant apply` is to let Claude Managed Agents resources live as files in a repository. It belongs to the `ant` CLI, which works with the Claude API from the command line, and it covers agents, environments and other Managed Agents resources. Since each resource is kept as a file, such as `./agents/summarizer.md` for an agent, it can be version-controlled together with the rest of the project. Once the command has run, the IDs of the applied resources are available in `claude-lock.json`.